**Q: On Claude Platform on AWS, do I have to loop over every region and workspace to collect all our Safety Cases?**

No loop is needed. Pick the base URL of any one region, because each region's base URL returns the Safety Cases of all regions. You can also leave out the `anthropic-workspace-id` header, which these requests don't need.

Authenticate with your AWS credentials. If you start from sample code written for the Claude API, it sends Claude API credentials to `https://api.anthropic.com`, so swap in your AWS credentials and your chosen regional base URL. The Safety Cases API, the part of the Compliance API that lists, reads, and responds to Safety Cases from Anthropic, is in beta on Claude Platform on AWS.